**Chats or projects are gone after copying to a new device**

Suppose an administrator has copied a user's Claude Desktop on third-party (3P) application-data directory and related folders to a new device, and chats, tasks, Code sessions, or projects don't appear. Three questions narrow down the cause. Does the user own the files that were copied? Do the old and new devices hold identical contents in the `ant-did` file? Are both devices on one organization? With MDM, that last answer comes from `deploymentOrganizationUuid` in each managed configuration, where matching values or no value on either device is correct. With the Enterprise Admin Console, it comes from the account menu at the bottom of the sidebar.